**Cleaning up our request builder. It adds a beta header whenever we cache a prompt for an hour. Can that branch go?**

Yes, as far as the 1-hour cache is concerned. On August 13, 2025, the 1-hour cache duration for Claude prompt caching stopped requiring a beta header. Code written before that date had to send one to use the longer duration, which is likely why your request builder has the special case.

Before you delete the branch, check what else it adds. The August 13, 2025 change applied to the 1-hour cache duration, so if the same code path also enables some other beta feature through a header, that feature has its own requirements and should be reviewed separately.